**A colleague's Rust loop for Claude Managed Agents parks approved custom tool calls in a `HashMap`. Looks over-engineered. Why not confirm and execute in the same arm?**

The map is there because sending a confirmation isn't the signal to run. In Managed Agents (beta), when an `AgentCustomToolUse` event has `evaluated_permission` of `Ask`, you send `user_tool_confirmation` and store the allowed call by ID. Execution waits for the server's echo, a `UserToolConfirmation` event whose `tool_use_id` matches and whose `result` is `Allow`:

```rust
// Ask arm, after sending an Allow confirmation
approved.insert(call.id.clone(), call);

// echo arm
Event::UserToolConfirmation(echo) => {
    if let (Some(call), Decision::Allow) = (approved.remove(&echo.tool_use_id), echo.result) {
        run(&call.id, &call.name, &call.input).await?;
    }
}
```

`Event` aliases `BetaManagedAgentsStreamSessionEvents`, `Decision` aliases `BetaManagedAgentsUserToolConfirmationResult`, and `run` is your closure that executes the tool and sends `user_custom_tool_result`.